An estimator asks for a quote at a plant that has never supplied its overhead figure. Down the hall, the production supervisor opens a morning report at the same plant, where nobody has set what an idle hour costs.

The Claude for Manufacturing plugin can hold a rate in two routes: an environment variable or the plant's private rates page. When a rate that a line needs is in neither, the skill blocks that line. It names the rate and both ways to set it, here `MFG_BURDEN_RATE` or an update to the rates page, says which lines are blocked, and quotes everything the rate does not touch. The estimator gets a partial quote with no guessed figure in it.

For the supervisor, when downtime cost per hour is not set in either route, the `daily-production-report` skill prices scrap only and states plainly that downtime is unpriced.